**`/mnt/memory` on a self-hosted Managed Agents host**

`/mnt/memory` is the parent directory under which a self-hosted Claude Managed Agents worker mounts memory stores (beta on the Claude API). Create it before the worker starts, and make it writable by the user the worker runs as. On hosts other than macOS, run:

```bash
sudo mkdir -p /mnt/memory && sudo chown "$USER" /mnt/memory
```

macOS hosts skip this command and use a separate setup, because their root volume is read-only.